`action` and `match` are two nested objects on a Bundle Domain, an entry returned by the beta Claude API endpoint List Bundle Domains, which lists the hosts a Claude Tag Bundle allows or blocks. In the example response, `action` is an object with a `type`, and `match` holds five fields: `condition`, `hosts`, `methods`, `path_patterns` and `ports`.

```json
"action": {
  "type": "allow"
}
```